A lookup tool often needs to take one of two identifiers. In the Model Context Protocol (MCP), the JSON Schema keyword `oneOf` expresses this inside `inputSchema`, next to the still-required `"type": "object"`:

```json
"inputSchema": {
  "type": "object",
  "oneOf": [
    {
      "properties": { "id": { "type": "string", "format": "uuid" } },
      "required": ["id"]
    },
    {
      "properties": { "name": { "type": "string", "minLength": 1 } },
      "required": ["name"]
    }
  ]
}
```

One branch requires a UUID-formatted `id`, and the other requires a `name` of at least one character. SEP-2106 (created 2026-01-06, Final) gives this schema for its `find_resource` tool. Older clients built before the SEP might not validate such composition keywords.